One unified method for linking AI models to varied data sources and tools plays a role for AI applications like the one a USB-C port plays for hardware. An open protocol fills that role by standardizing how an application hands context to a large language model. Its name is the Model Context Protocol, and it is usually written as the abbreviation MCP.